**Q: Do useful things Claude learns ever make it into our actual runbook, or do they stay in its notes?**

A: There is a path from the notes to the runbook, and a person controls it. The claude-tag-oncall plugin for @Claude Tag in Slack keeps an oncall memory, one file for the workspace with a section per team. A fact recorded there gets proposed for promotion in two cases: when it has been confirmed three times, or when it has grown into a procedure. The destination is the team's own runbook or policy doc. A person accepts the promotion, and the oncall memory then keeps a dated pointer to it.